**Where can I see how many web searches a Managed Agents thread ran, and how many tokens went into creating cache entries?**

Both are under `usage` on the session thread object, which the Claude API's Archive Session Thread endpoint (beta) returns. The example response shows:

```json
"cache_creation": {
  "ephemeral_1h_input_tokens": 0,
  "ephemeral_5m_input_tokens": 0
},
"server_tool_use": {
  "web_fetch_requests": 0,
  "web_search_requests": 3
}
```

`cache_creation` counts tokens used to create prompt cache entries, split by cache TTL into the `5m` and `1h` fields. `server_tool_use` is cumulative server-executed tool usage, with separate fetch and search counts. It is absent until server-tool tracking is available for the thread, and `usage` itself is null until the thread's first idle transition.